**Q: `streamStream()` just hangs when I reattach to a running Claude Managed Agents session. No error, no events, plain PHP client. Why?**

The likely cause is the HTTP client. PHP's default buffered PSR-18 client never returns for the session event stream, which is open-ended. Pass a streaming Guzzle client as the `transporter` request option on that call:

```php
$streamingClient = new GuzzleHttp\Client(['stream' => true]);

$stream = $client->beta->sessions->events->streamStream(
    $session->id,
    requestOptions: ['transporter' => $streamingClient],
);
```

Guzzle is installed alongside the SDK with `composer require "anthropic-ai/sdk" "guzzlehttp/guzzle"`. Only `streamStream()` calls need the streaming transporter; other calls, such as listing or sending events, keep the default client. Once the stream is open and buffering, list the session's past events, and then read the live stream while skipping event IDs already seen.